Claude Sonnet 5.5 and Claude Haiku 5.5 restrict `block_binding`, the beta field inside `thinking` that sets how the Claude API handles thinking blocks failing the prefix check. It works on them only with adaptive thinking. Under any other thinking setting, two options remain for turns kept after compaction: meet every condition for kept thinking, or remove those turns' `thinking` and `redacted_thinking` blocks. The field needs the header `thinking-binding-controls-2026-08-01`.

```python
thinking = {"type": "adaptive", "block_binding": {"prefix_mismatch_behavior": "drop_block"}}
```